A tier spend cap on the Claude API, meaning the most an organization can spend in a calendar month, halts API usage when spending hits it. The pause runs until 00:00 UTC on the first day of the next month, so a cap reached on March 12 blocks usage until April 1 at 00:00 UTC. Requesting a higher limit is the way to shorten the wait, because moving to a higher tier restores access.